**Idle sessions in Anthropic-hosted Claude Code cloud environments**

An idle session is a Claude Code cloud session that has gone a few minutes without activity. In an Anthropic-hosted environment, its virtual machine (VM) then pauses with its files saved, and a paused VM can later be reclaimed. If the session uses a personal environment and your organization turned off personal environments, the paused VM can't restart.